Something is off in a genealogy research assistant. Its developer asks the Claude API for a summary after each family branch is finished, receives one, and adds it to the end of the history. The conversation is no shorter than before.

The missing step is the swap. With compaction on demand, a beta feature enabled by the header `compact-2026-09-04` and the top-level `compaction` parameter, the developer decides when compaction happens by sending a request. The code to write is a compaction loop with two jobs:

1. Request the summary, which Claude writes on the server and returns as a compaction block.
2. Swap it in: place the returned block first in `messages`, in place of the messages it summarizes.

For the genealogy app, that means removing the summarized turns from the history and starting the next request with the block rather than appending it.